**Any speed gain from streaming no thinking text?**

*If I set the thinking `display` field on the Claude API so nothing readable streams, I skip the reasoning step and get my answer straight away, right?*

No. That setting changes what is sent during the thinking phase, not whether the phase happens. The model's thinking still runs in full. The possible gain comes afterward: the final text that follows the thinking can start sooner. Your users will still see nothing readable from the model while it thinks.

Actually reducing thinking is a different kind of change. Lowering effort or turning thinking off is a tradeoff that exchanges capability for seconds, and it needs to be checked on your eval, the quality test set for your task.